Anyone who had already picked a width in Settings → Appearance kept it through the Claude Desktop update of 2026-07-07. For people on the default, v1.19367.0 made Code conversations appear in a narrower column intended to be more readable. The value that changed was the default width of the Code transcript and composer.